The Bubble editor is where an app built with the Bubble MCP (beta) gets launched, according to Bubble's Claude marketplace listing. The Bubble MCP is the connection through which Claude builds the app on Bubble. When the user is ready to launch, they deploy from the editor in one click. Publishing to the App Store and the Google Play Store also happens from the editor.